# Specification: failure handling for a Python wrapper around the Managed Agents API

This specification lists how an internal helper library should react when Claude Managed Agents (beta, header `managed-agents-2026-04-01`) rejects a call. `client` is a configured Python SDK client. The library makes calls of these two kinds:

```python
agent = client.beta.agents.create(
    name="Geo-pinned assistant",
    model={"id": "claude-opus-5-6", "inference_geo": "us"},
    system="You are a helpful assistant.",
)

updated_agent = client.beta.agents.update(
    agent.id,
    version=agent.version,
    system="You are a helpful coding agent. Always write tests.",
)
```

1. **400 after setting a geo.** `inference_geo` pins where inference runs and takes `"us"` or `"global"`. A model that doesn't support the field produces a 400. Surface it to the caller as a configuration error. After a successful call, confirm the pin through `agent.model.inference_geo`.
2. **409 on update.** The supplied `version`, which must be at least 1, no longer equals the agent's current version. The library must reread the agent and retry. It must expect this error even when the values it sent are identical to the stored ones.
3. **429 on update.** Too many writes reached one agent at the same time. Report this separately from a version conflict.
4. **Archived agent.** The API refuses updates to it.
5. **Blocked sessions.** A pin is compared with the workspace's `allowed_inference_geos` list when it is set, when a session is created and on each turn. Once the list excludes the pin, new sessions fail and running sessions refuse more turns, even though the pin was valid earlier. Workspaces rely on this for compliance and data residency.

A successful update needs only the changed fields, preserves the rest, and produces a new version when the configuration changes. Some behavior differs on Amazon Bedrock.